**Q: Claude Sonnet 5 at medium effort is skimming over hard problems. My habit is to fix weak reasoning through prompt wording. What should I add?**

Change the effort setting before you change the prompt. Effort is the parameter that tunes intelligence against token spend. When Claude Sonnet 5 reasons shallowly on complex problems, including hard workloads at `medium`, the first lever is raising effort to `high` or `xhigh` rather than prompting around it. If you then need finer control, prompt for it directly.

Prompt guidance also has a place when latency requirements force you to stay at `low`. In that case, add a targeted instruction such as:

```text
This task involves multistep reasoning. Think carefully through the problem before responding.
```